# How to Find a Claude Tag Bundle's ID with the Python SDK

A Bundle in Claude Tag is a named set of access, with optional instructions, that gets attached to Slack channels or workspaces. Reading or attaching a particular Bundle through the Claude Tag API takes its ID, which begins with `capp_`. The API is a beta (header `experimental-claude-tag-2026-10-21`) limited to Claude Enterprise organizations.

**1. Prepare the key.** Put an Enterprise Admin API key in `ANTHROPIC_API_KEY`. Reading needs the `read:claude_tag` scope. Making changes needs `write:claude_tag`.

**2. List the organization's Bundles.**

```python
client = anthropic.Anthropic()

bundles = client.beta.organization.claude_tag.bundles.list()

for bundle in bundles:
    print(f"{bundle.id}: {bundle.display_name}")
```

The loop requests further pages automatically as needed. Underneath, the response is a paginated list with the newest Bundle first:

```json
{
  "data": [
    {
      "type": "bundle",
      "id": "capp_011CZkZjLP1cWxj5EtMmdgbq",
      "display_name": "Support tools",
      "description": "Issue tracker and the support runbooks repository.",
      "instructions": "Check the support runbooks before you answer a customer question.",
      "created_at": "2026-09-12T08:15:30Z",
      "updated_at": "2026-09-30T13:02:47Z"
    }
  ],
  "next_page": null
}
```

The Bundles sit in `data`, next to the `next_page` field. Each item has the `type` value `"bundle"`, an `id`, a `display_name`, a `description`, its `instructions`, and two timestamps.

**3. Read a single Bundle.** When the ID is already known, pass it to `retrieve`:

```python
bundle = client.beta.organization.claude_tag.bundles.retrieve(
    "capp_011CZkZjLP1cWxj5EtMmdgbq"
)

print(bundle.display_name)
```